Minutes after an operator halted a run, a satellite-imagery company's server is still pegged at full CPU, stitching map tiles. The agent's history shows an error for that step, yet the stitching continues.

This is how a Python SDK worker behaves in self-hosted Claude Managed Agents (beta, header `managed-agents-2026-04-01`). The stitcher is a synchronous custom tool, one defined with `@beta_tool`, and the Python worker can't cancel that kind of tool when a session is stopped. It first waits for such calls to finish, up to 150 seconds in total rather than per call. It then leaves any unfinished tool running and posts an error result for its call.

The error result therefore doesn't mean that the function ended. Adding `force=True` to `client.beta.environments.work.stop()` doesn't end an in-flight tool call any sooner either; it only marks the work item `stopped` immediately.